**Our hospital group would like employees to work with patient information in Claude Enterprise. What has to be in place first?**

You need the HIPAA-ready configuration of Claude Enterprise, which is available with a BAA (business associate agreement) from Anthropic. That configuration has to be enabled. Once it is, your organization can process Protected Health Information (PHI) through Claude in accordance with HIPAA. Claude Enterprise is the plan that gives employees access to Chat, Claude Cowork, Claude Code, and company connectors. Anthropic has a HIPAA-ready option for the Claude Platform as well, for teams that build on the Claude API.